Order matters when an admin caps monthly spending on Claude Platform on AWS: a recipient comes before the amount. For a limit on one workspace, the address may be entered under **Workspace limits**. Entering it in **Email recipients** under **Organization limit** instead serves organization and workspace limits alike. With one or more recipients saved, pick the workspace in the dropdown menu if the limit is for a workspace, then find **Monthly spend limit** in the Claude Console and click **Set limit** or **Adjust limit** beside it.